Adding your old Claude Science desktop app work to Claude through claude.ai/move-claude-science produces plugins from one part of that work, namely the Specialists you created in the app. An organization with HIPAA compliance enabled is the exception, and in that case the Specialists are not brought over as plugins.